**Q: Can I paste any OAuth client secret into the Admin Console for a remote MCP server in Claude Desktop on 3P?**

No. For the `oauth.clientSecret` field of a `managedMcpServers` entry, the Admin Console stores only a Google Desktop-app secret, the kind that begins with `GOCSPX-`. For other secrets, use `oauth.clientSecretHelper`, a script that prints the secret as a JSON object with a single `clientSecret` key:

```json
{"clientSecret": "…"}
```

If an entry sets both fields, the helper script takes priority over `clientSecret`. Before configuring either one, check whether your provider needs a secret at all, because `clientSecret` is meant only for providers that require one. A secret also belongs alongside a `clientId`. Without `clientId`, the app drops an entry that sets either field.